**Q: I'm automating organization admin with the Anthropic Ruby SDK. Which versions do I need for telemetry destinations, workspace rate limits, forced sign-out and fetching specific workspaces?**

Each arrived in a different release of the Anthropic Ruby SDK:

- Telemetry destinations in the Admin API, plus a telemetry destination test endpoint, came in 1.79.0 (2026-10-14).
- Workspace rate-limit updates in the Admin API came in 1.81.0 (2026-10-20).
- Support for signing organization members out everywhere came in 2.6.0 (2026-11-05).
- List workspaces gained an `include_default` parameter in 1.77.0 (2026-10-07) and an `ids` filter in 2.5.0 (2026-11-04).

The newest of these changes is the sign-out support, so 2.6.0 is the first release that follows all of them.